Whether you have to ask Anthropic before registering a URL for organization events depends on what your Claude API organization can use. With HIPAA readiness not enabled, being able to use customer-managed encryption keys means no request is needed. Without that ability, even with customer-owned storage, the route is your Anthropic account team. An organization that lacks this beta feature, organization webhooks, gets a `404` in response to its webhook requests.